pdf-token-saver is one of the two components included in the PDF Token Saver plugin for Claude. Its description names four purposes: summarizing a PDF link, reading a paper or report, answering a question about a PDF, and saving tokens when PDFs use up the usage limit. On when to apply it, the description says: "Use for every link to a PDF, one or several, and to read an attached scan."